**Why Claude Code skips the console connection with a custom base URL**

Two conditions together make Claude Code leave the Enterprise Admin Console connection unused: the console's base URL points somewhere other than the cloud provider's own service address, and the computer's managed settings supply a cloud credential. VPC endpoints don't meet the first condition, because they count as the provider's own address. On Microsoft Foundry, any base URL meets it, since none is treated as the provider's own. To find the credential at fault, run `/status`, which names it, for example `GOOGLE_APPLICATION_CREDENTIALS` or `AWS_ACCESS_KEY_ID`.